Saving or acting on text that was stitched together from `event_delta` previews is a mistake in a Claude Managed Agents (beta) application. Previews are best effort, and under load the server might stop sending them partway through, which leaves the accumulated text incomplete. Use that text for display during generation only, then replace it. The replacement, complete whether or not deltas were shed, is the buffered `agent.message` event.